**I'm drawing a timeline of what my Claude agent did in one response. Once a `text` or tool block shows up, is the thinking finished?**

Usually, but server tools are the exception. When Claude thinks, a Messages API response puts thinking blocks at the start of `content`, ahead of `text` and `tool_use` blocks. If the request uses server tools, further thinking blocks can appear after a tool result inside that same response, so your timeline should walk the whole `content` list in order.

Plan for a variable count as well: a response may carry no thinking block, a single one, or several consecutive ones. Each block has one job. It contains either reasoning or exactly one progress update.